**No prompting page titled "Mythos"?**

*I'm building on Claude Mythos 5.1 and can't spot a prompting guide with that name. Did Anthropic skip it?*

It wasn't skipped. The advice for Claude Mythos models lives in the prompting guides named after Claude Fable models, and you match them by version number. For Claude Mythos 5.1, read "Prompting Claude Fable 5.1". Likewise, "Prompting Claude Fable 5.2" also covers Claude Mythos 5.2, and "Prompting Claude Fable 5" also covers Claude Mythos 5. Pick the guide with your exact version, because each one lists different topics. The 5.1 guide describes differences from Claude Fable 5, while the Fable 5 guide describes differences from Claude Opus 4.8.